# Reading an item's page in Claude's organization plugin settings

On Claude Team and Enterprise plans, Owners govern the plugins and skills that members use in claude.ai and Cowork from **Organization settings**. The list of items appears on the **Inventory** tab of **Plugins & skills** or, in the layout with a **Library** group, on the **Plugins** page. Selecting any row opens a page devoted to that item.

What the page contains depends on where the item came from. When the organization uploaded the item or syncs it, the page reports three things: the item's availability along with any group settings, what it connects to, and its versions. Each version is recorded with a date, the person who added it, and the route by which it arrived, for example a GitHub push or an upload. When a member created the item for their own use, the page names the creator, lists the people it has been shared with, and shows any request to publish it.

The arrangement depends on the starting point. Opened from the **Inventory** tab, the page is divided into sections such as **Connectors & tools** and **Version history**. Opened from the **Plugins** page, it carries identical information on tabs.

There is a shortcut to the versions: the menu at the end of the item's row in the table includes **Version history**. In that list, **Current** marks the version that members receive now, and **Compare with current** in another version's menu shows what changed.

The page also surfaces security scan problems. If the item's scan produced a warning, failed, or couldn't run, a notice states the result and the reason. The scan can be repeated by opening the menu on the item's page and choosing **Retry scan**.